Imagine a system prompt tuned against an eval on a single model and then deployed behind two. The tuning addressed the failures of the model it ran on, and the other model may fail in different places, so the measured improvement cannot be assumed to carry over. Before recommending the winning version, the developer re-runs it once on the remaining model or models and reports each model's score separately. `/claude-api hillclimb` calls this step the second-model check.